**Three ways to sidestep problems in a Claude Code rollout**

Teams that roll out Claude Code can avoid the most common adoption problems in three ways, according to Anthropic. They should stay out of the "do everything" trap of handing over massive, unbounded tasks. They should overcome the context gap left by vague descriptions of a problem. They should also make prompt engineering a priority. These three recommendations form the fifth chapter of Anthropic's guide on scaling agentic coding across an organization, titled "Avoiding common challenges to adoption."